**Cleanup code that waits forever for confirmation**

A warehouse inventory reconciler has a shutdown routine: send a stop to each running agent, then poll the history until the stop shows up. For one session the routine hangs, although the send call succeeded.

That Claude Managed Agents session had hit its budget, the spending cap at which work pauses, and all its threads were sitting at the cap. The routine's stop is a `user.interrupt` event, sent here with the TypeScript SDK:

```ts
await client.beta.sessions.events.send(sessionId, {
  events: [{ type: 'user.interrupt' }],
});
```

In this state the platform accepts the interrupt and then ignores it. The event never appears in the event list, and nothing about the session changes.

The routine should first check the session-level `stop_reason` and skip the wait when it is `budget_reached`. If the work should go on, raise or remove the budget.